**Q: Who is LG CNS? I saw the name in a Claude customer story and only know LG for TVs and appliances.**

LG CNS is the IT services and digital transformation arm of LG Group. It has approximately 7,000 employees and reported $4.2 billion in revenue for 2025, according to Anthropic's customer case study on the company. For more than 35 years it has built and operated mission-critical systems for financial institutions, manufacturers and public-sector organizations. It appears among Claude's customer stories because Claude Code is the engine of LG CNS Build Factory, its service for modernizing decades-old enterprise systems. The case study lists the company under professional services in Asia Pacific, with AWS as the partner.